A data analyst who hikes on weekends wants to compare how different models plan the same national park trip. The moment she chooses one from the app's picker, the request fails.

She is using the road trip planner quickstart in anthropics/claude-quickstarts, whose model picker relies on the Claude Managed Agents selector `agent_with_overrides`. Her error is a 400 reading "Agent must be a non-empty Agent ID or agent_reference"; the older wording is "Extra inputs are not permitted". Either message means her org's gate for `agent_with_overrides` is not open yet. A closed gate rejects the selector as an unknown agent shape, which explains why the message talks about the agent and not the model.

The quickstart says to use the default model until the org is enrolled in the update.